A release manager at a fintech company built an inventory table with a single "version" column for each Claude plugin. On reading his first real record, he finds two different version identifiers and no obvious place to put the second.

The table needs more columns. In the Claude Plugins API, which is limited to Claude Enterprise organizations without HIPAA readiness enabled, Get Plugin (`GET /v1/organizations/plugins/{plugin_id}`) returns both `latest_version_id` and `served_version_id`. Each starts with `pluginver_`, and the two can differ, as in this excerpt of an example response:

```json
{
  "latest_version_id": "pluginver_01KaZmQpRsTuVwXyZ2b4c6d8",
  "served_version_id": "pluginver_01K9wPcHd4Rm2Tx8Vq6Ln3Sb",
  "served_version_pinned": true,
  "components": [
    {
      "description": "description",
      "name": "review-pr",
      "type": "skill"
    }
  ]
}
```

He stores both IDs and the boolean `served_version_pinned` separately. He also adds a table for `components`, a list whose entries each have a `name`, a `description` and a `type` such as `skill`.